Suppose a `get_weather` tool for the Claude Messages API takes a required `location` and an optional `unit`, and you want Claude to see calls both with and without the unit. Write three sample inputs, and drop `unit` from the last:

```json
"input_examples": [
  {"location": "San Francisco, CA", "unit": "fahrenheit"},
  {"location": "Tokyo, Japan", "unit": "celsius"},
  {"location": "New York, NY"}
]
```

This array belongs directly on the tool definition, next to the tool's `name`, `description` and `input_schema` rather than inside the schema. The field that carries it is `input_examples`.